`vertex` and `google-cloud` both connect the Anthropic Rust SDK (beta) to Claude Models on Google Cloud, but these Cargo features serve different offerings. `vertex` adds the client for the Google managed offering, in `anthropic::platforms::vertex`. `google-cloud` adds the client for the Anthropic managed offering, in `anthropic::platforms::google_cloud`, spelled with an underscore. With `vertex` turned on, a client is built like this:

```rust
use anthropic::platforms::vertex;

#[tokio::main]
async fn main() -> anthropic::Result<()> {
    let client = vertex::ClientBuilder::from_env()
        .region("global")
        .project("my-project")
        .build()?;
    Ok(())
}
```